**Dictation in Claude is phone-only, right? I'd like to speak my prompts at my desk.**

That's mistaken. Anthropic's November 20, 2025 article about the Claude apps says dictation is available on both mobile and desktop, for times when you would rather talk than type, so you can use it at your desk. The feature that Anthropic tied to mobile is voice mode, which lets you hold natural spoken conversations with Claude for brainstorming, quick questions or working through problems. Dictation is the one listed for both kinds of device.